**Q: Why doesn't the inventory planner in Anthropic's small-business plugin just give me a number to order? All that arithmetic seems like a lot to print for each item.**

The inventory-planner skill's velocity-and-reorder reference gives a practical reason: visible reasoning is faster to approve. When a reorder line shows the sales rates, stock on hand, lead time, target and rounding, the reference says the owner approves it in about ten seconds. A bare number has the opposite effect. In the reference's words, a bare "order 240" gets rebuilt by hand every time. That is why the skill has Claude show its work on every line instead of returning only a quantity.